An employment lawyer at a company shares a small department with a colleague who handles trademarks and another who handles disputes. Each wants to know whether there is something ready-made for their own specialty, since none of them has time to build a tool.

Anthropic's deployment guide for the legal industry presents 12 pre-built practice-area plugins for Claude. A practice-area plugin is one purpose-built for a particular field of legal work. The 12 span nine areas: Commercial, Corporate, Employment, Privacy, Product, Regulatory, AI Governance, IP, and Litigation. The employment lawyer's field is on that list, and so are IP for the trademark colleague and Litigation for the one handling disputes. Anthropic announced the guide, with this count of 12 plugins, in its May 15, 2026 article "Deploying Claude across the legal industry."